**Letting the daily-brief agent read private Slack channels**

Private channels cannot be read with the default permissions of the Slack app in Anthropic's daily-brief quickstart, a scheduled agent built on Claude Managed Agents (anthropics/claude-quickstarts). The app starts with only `channels:history` and `chat:write`, so a third scope, `groups:history`, has to be added. Before making that change, users are told by the README to read the project's security notes. The place to add the scope is the app definition file, `slack/manifest.yaml`.